A first-year analyst is checking an income statement in which a loss appears as -$123 in one row and amounts have differing decimals in others. She wants to know how money should be shown in the workbook.

Rule 1 of the datapack-builder skill in Anthropic's Investment Banking plugin covers financial data, meaning anything that measures money. Such data uses currency format with a $ sign. The words that trigger the rule are Revenue, Sales, Income, EBITDA, Profit, Loss, Cost, Expense, Cash, Debt, Assets, Liabilities, Equity and Capex.

The format depends on the unit:

```
Millions:  $#,##0.0
Thousands: $#,##0
Negatives: $(123.0) NOT -$123
```

In her statement, reported in millions, the loss belongs in parentheses as $(123.0), and every money row takes one decimal place.